A customer service agent adds his company's workflow connector to Claude and compares notes with a friend at another company. The friend describes tools that the agent does not see in his own list, and he asks whether something is broken.

The answer may lie in who set up the connector. The ServiceNow listing in the Claude marketplace says that if a ServiceNow admin provisioned the connector for an organization, the tools available to its users reflect that admin's configuration. When his admin set up the ServiceNow connector for the company, the agent's tool list followed those settings. Two people at different organizations can therefore see different tools, each set matching how their own ServiceNow admin configured the connector.